For a weekly digest, a museum's digital team wants one line per edit to the setup that Claude uses in Slack: did someone touch the guidance, the code access or the add-ons?

In Claude Tag (API in beta, Claude Enterprise organizations only), that setup is a Bundle, which event names call a proxy profile. With the Compliance API on, the Activity Feed records `ccr_agent_proxy_profile_updated` when a Bundle's instructions, repositories or plugins change, and `updated_fields` says which:

```python
BUNDLE_PARTS = {
    "system_prompt_addendum": "Instructions",
    "github_installation_permissions": "Repositories",
    "plugin_ids": "Plugins",
}
```

The digest can report "Instructions changed," but it can't quote the new wording from this event, because the event doesn't contain the text of the instructions. A before-and-after view of that text needs copies kept somewhere else.